The `anthropics/anthropic` Terraform provider, a beta tool for managing Claude Platform resources as code, has different coverage on each cloud platform. Claude Platform on AWS and Claude Models on Google Cloud (Anthropic managed) support many of the provider's organization and Claude Managed Agents resources. For Claude Managed Agents on Amazon Bedrock, the manageable resources are agents, memory stores, and memories.